Measure how many tokens each task consumes with no budget in place, and take the 99th percentile of that distribution. That value is the starting point for a Claude API task budget, the beta control that shows the model a token allowance, which requires streaming and is supported on only some current Claude models. From there, try higher and lower values. Anthropic's coding measurements showed proportionally large cost savings for a loss of a few points of pass rate, with each further tightening costing more in passing tasks.